**The two places where `ant` expands an `@` path**

An `@` file reference is a path, prefixed with `@` and wrapped in quotes, that `ant` (the Claude API's CLI) replaces with the file's contents before sending the request. The CLI expands it in a JSON or YAML document passed on stdin and in a structured flag value such as `--message`.

```yaml
# in a stdin document
system: "@./prompts/researcher.txt"
```

```text
# inside a --message value
data: "@./scan.pdf"
```

A stdin document is able to name any file readable by you, and those contents go into the request. Accept one only from an origin you trust as fully as your own command line.